# First session with `ant`: learning an unfamiliar endpoint

New users of `ant`, the command-line client for the Claude API, usually arrive with a goal such as "create a session" and no knowledge of the exact command. Commands have the shape `ant <resource>[:<subresource>] <action> [flags]`, and learning one means filling in those slots and then checking the result.

The resource slot comes first. `ant --help` prints, right in the terminal, the list of API resources that the CLI exposes. Sessions are in beta, so they sit under the `beta:` prefix alongside agents, deployments and environments.

The flags come next. Any subcommand describes its own flags and parameters when `--help` is appended:

```bash
ant --help
ant beta:sessions create --help
```

A flag name tells only part of the story when the value is structured, as with `--agent`. The Claude API reference supplies the rest. No resource that `ant` exposes is missing from it, and it spells out the parameters of each endpoint, the fields of the request and the schema of the response.

The last step is to run the command and compare what was sent with what was intended:

```bash
ant --debug beta:sessions create \
  --agent '{type: agent, id: agent_011CYm1BLqPXpQRk5khsSXrs, version: 1}' \
  --environment-id env_01595EKxaaTTGwwY3kyXdtbs \
  --title "CLI docs test session"
```

`--debug` is a global flag that works on every command. It displays the HTTP request and response exactly as exchanged, headers and bodies included, while hiding API keys. Here it reveals how the relaxed YAML-like value of `--agent`, with its unquoted keys, ended up in the request body.